Before a gym chain's staff add a new Claude plugin, Tom, who looks after their software, wants a list of what gets installed and which server it talks to.

For Conversations & SMS for GoHighLevel, a MakeBox plugin on the Claude marketplace, the list has two parts. The first is one connector, Makebox Ghl, which connects to `mcp.makebox.ai`. The second is a set of eight skills, each aimed at one kind of task:

- `comment-for-team`
- `export-messages`
- `more-gohighlevel-tools`
- `reply-in-conversation`
- `schedule-message`
- `summarize-conversation`
- `tidy-inbox`
- `use-message-templates`

Seven of the skills handle conversations and messages, from replying to exporting. The eighth, `more-gohighlevel-tools`, covers every part of GoHighLevel other than conversations.